**My MCP tool returns links to files instead of the file contents. Where do those links show up in my TypeScript Agent SDK app?**

Each file that an MCP tool returns by reference reaches you as an `SDKMcpResourceLink` entry. Claude Code builds one entry from each `resource_link` block in the tool's result. The place to look depends on how the call finished. Normally the list is the camelCase `resourceLinks` property on `SDKUserMessage.tool_use_result`. When the call finished in the background, the list is the snake_case `resource_links` property on `SDKTaskNotificationMessage`, the message that reports a background task's outcome. Check both if your tools can run either way, and note the different spellings. This type requires Agent SDK v0.3.257 or later.